`server-side-fallback-2026-07-01` is the beta header for server-side fallback, which retries a refused request on another model inside one API call. Two platforms support the feature: the Claude API and Claude Models on Google Cloud (Anthropic managed). Its status is beta on each of them. In the Python SDK, the header value goes in the `betas` argument of `client.beta.messages.create`:

```python
betas=["server-side-fallback-2026-07-01"]
```